**Q: Longtime Daffy member here. If I add Daffy MCP to Claude, can I ask how my investments are doing as well as what the balance is?**

Yes, both are covered. With the Daffy MCP plugin from the Claude marketplace, you can ask four kinds of question about where your donor-advised fund stands: what the balance is, how much you can give right now, how the fund is invested, and how it has performed. You might ask Claude, "How much can I give from my Daffy fund today, and how is the fund invested?" The plugin's tools include `get_fund_balance` and `get_portfolio`.